**Troubleshooting: Claude isn't offering or using a design system**

In Claude, a design system supplies a company's colors, type and components for decks, designs and prototypes. It is selected in the message box under + > Design system. The feature is in beta on Pro, Max, Ultra, Team and Enterprise plans.

**The + menu has no Design system entry.** On the Free plan the feature isn't available. On Team and Enterprise plans, an owner has to turn the Design systems template on under Organization settings > Artifacts, and on Enterprise it starts switched off. An Enterprise owner may also have limited design systems to some groups.

**One particular design system is missing, and it came from claude.ai/design.** Look for a Standalone tag beside it in Settings > Design systems. The tag means it is still in standalone Claude Design and hasn't been migrated. When the place to start the migration can't be found, either someone in the organization has already run it (the same Settings page shows what came over) or design systems are switched off and an owner must enable them.

**The deck came out without the brand.** Read the chip under the message box. No design system means none is selected, which is what happens when every checkbox in the menu is cleared. Select the design system in + > Design system. If the organization has no default, ask an organization owner to set one.

**A different design system was selected than the organization's default.** The default is preselected when teammates start a deck or a design, but it doesn't replace a design system you already picked on the same device.